Tenant Restrictions stop applying to some connections of a Claude Enterprise MCP tunnel under one TLS inspection choice, because those connections have no Tenant Restrictions header. The same choice requires exempting two hostnames on the network's forward proxy. In return, a forward proxy that intercepts TLS can't see the tunnel's connect token; it observes only requests from the setup component, along with that component's setup token. This choice is called "Exempt the tunnel client".